**Drop reasons for cross-session messages in Claude Code**

The line `Cross-session message was dropped at the recipient session's inbox` gives one or more of four reasons after a dash:

* `its queue of undelivered peer messages was full`: the recipient already held as many undelivered messages from other sessions as its queue allows.
* `you sent faster than that session accepts`: messages came in quicker than the recipient takes from one sender.
* `it repeated your previous message`: the text matched one sent to this recipient shortly before.
* `a relay loop between sessions was cut`: the message extended a long reply chain that can be cut off, such as one including a session beyond this machine.